**The verdict and the explanation are encrypted differently**

Sketching an architecture note for a karaoke-lyrics app, a developer writes "security sign-offs: under our key" and moves on. His organization supplies its own key through customer-managed encryption keys (CMEK). A reviewer asks whether that single line is accurate.

It needs splitting. A sign-off on the Security posture page in claude.ai is an attestation, a record of how the organization stands on a security control, and Anthropic stores it in two parts. With CMEK:

- The comment, the written answer saved with the attestation, is stored encrypted with the organization's key.
- The fields, such as the control, the value, the time and the attester's account, are stored but not encrypted with that key.

One exception belongs in the note too. A comment saved before the organization's key takes effect stays under Anthropic's key.